The `payload` object of a PagerDuty Events API v2 `/v2/enqueue` event holds eight fields: `summary`, `source`, `severity`, `timestamp`, `component`, `group`, `class` and `custom_details`. `summary` is brief text shown in the PagerDuty UI, `source` is a hostname or system identifier, and `custom_details` takes arbitrary JSON. These example values come from the `pagerduty-api` skill in Anthropic's claude-tag-plugins repository:

```json
"payload": {
  "summary": "Brief text shown in PD UI",
  "source": "Hostname or system identifier",
  "severity": "critical" | "error" | "warning" | "info",
  "timestamp": "2024-01-01T00:00:00Z",
  "component": "database",
  "group": "prod-us-east",
  "class": "high_latency",
  "custom_details": {"arbitrary": "json"}
}
```